A freelance developer who maintains websites for several clients wants one default routine his coding assistant follows before it touches any file, but he is unsure what the routine should cover. Anthropic's November 25, 2025 guide to CLAUDE.md, the file that gives Claude Code persistent project context, says a solid default workflow addresses four questions before changes are made:

1. Is this a question about current state that requires investigation first?
2. Does this need a detailed plan before implementation?
3. What additional information is missing?
4. How will effectiveness be tested?

He can write these questions into each client's CLAUDE.md. The guide's reasoning is that unplanned changes cause rework, such as missed requirements, a wrong architectural approach or broken existing functionality.